Results for a fitness-coaching chatbot's cost search were gathered by two engineers. One copied costs from the eval harness's ledger; the other priced tokens the way the Claude API bills them. Merged into one document, the rows look comparable, and nothing indicates which method produced which figure.

Each cell in a Claude cost walk (one model at one effort level) should state its billing basis, such as harness ledger or API billing. The same run can report materially different costs under different accountings, because a harness may count cache reads and writes differently from the API.

The engineers add a basis label to every row and compare only rows that share one. When presenting, they lead with ratios between cells on the same basis, since those ratios are more robust than absolute cost figures.